The deployment-orchestrator agent file in `enterprise-devops`, a sample Claude Code plugin from Anthropic's plugin-structure skill, opens with YAML frontmatter, the metadata block between `---` lines. It holds two fields, `description` and `capabilities`:

```markdown
---
description: Orchestrates complex multi-environment deployments with rollback capabilities and health monitoring
capabilities:
  - Plan and execute multi-stage deployments
  - Coordinate service dependencies
  - Monitor deployment health
  - Execute automated rollbacks
  - Manage deployment approvals
---
```

After the frontmatter comes a Markdown body that covers the agent's expertise, its orchestration process and its integrations.